**Who actually executes `get_record`?**

*Beginner question. In Anthropic's inventory agent I only see a name, a description and a schema passed to the Claude API. Does Anthropic fetch the data for me?*

Your program does. The definition describes the tool to Claude, and the lookup runs in the developer's Python code. When a `tool_use` block arrives, the agent reads the requested ID from `block.input["id"]` and checks a dictionary of made-up product and supplier records:

```python
RECORDS = {
    "MUG-7": "stock: 140, weekly sales: 45, supplier: SUP-2",
    "SUP-2": "lead time: 4 weeks, minimum order: 200 units",
}

content = RECORDS.get(str(block.input["id"]), "Not found")
```

That value becomes the `content` of the `tool_result` block. An ID missing from `RECORDS` produces the string "Not found" as the result. `get_record` is the agent's only tool.